A custom classifier in a note-taking app's repository helps evaluate GitHub pull requests, and a developer hopes to read its prompts in the service that screens his company's Claude traffic. He finds none, and no trace of the automated reviews either.

That service is an AI security server for Inference hooks, the Claude Enterprise feature that returns allow or deny verdicts on governed requests. Two pull request features that Anthropic runs fall outside it. Claude Approvals (beta) makes model calls to evaluate pull requests, including runs of repository-defined custom classifiers; the pull request content, classifier prompts and tool calls in those calls aren't sent to the endpoint. Code Review (research preview) reviews pull requests with calls that aren't sent either.

A local review is different. When a user runs this in Claude Code, it is governed:

```
/code-review
```